**Access to self-hosted Claude Managed Agents**

Access is a requirement for self-hosted Claude Managed Agents, and it is obtained by request: contact your Anthropic account team. The path differs for people who belong to a Claude Console organization with access already in place. They sign in to the Claude Console at https://platform.claude.com and switch to that organization.